The launch-review skill in Anthropic's product-legal plugin (claude-for-legal repository) scripts what Claude says when legal research coverage is thin. Claude states how many results came back and from which tool, then lists four options: (1) broaden the search query, (2) try a different research tool, (3) search the web, or (4) flag as unverified and stop. Web results are tagged `[web search — verify]` and should be checked against the issuing authority before anyone relies on them. Under the skill, a lawyer decides whether to accept lower-confidence sources.